Nadia builds an internal tool that launches Claude Code for her colleagues, and it gives every session its own config directory. Inside that directory, Claude Code keeps transcripts in a per-project folder. Nadia would like that folder to carry a short name that her tool picks, and she has been considering renaming it with a script after each run.

An environment variable covers this. Claude Code 2.1.234, released on August 17, 2026, added the optional `CLAUDE_CODE_PROJECT_DIR_NAME`, which lets hosts that give each session its own config directory choose a short name for the per-project transcript directory.

Her tool sets `CLAUDE_CODE_PROJECT_DIR_NAME` to the chosen name in the environment of each session it starts. The variable is optional and meant for hosts with that one-config-directory-per-session arrangement.